# Two copies of every memory: the store and the sandbox disk

A memory store is a collection of memories that a Claude Managed Agents session attaches as a resource. In self-hosted sandboxes, where the feature is in beta, each memory exists twice while a session runs: once in the store and once as a file on your machine.

Your worker, the process that claims work items for the environment, makes the second copy. When it claims a work item for a session with stores attached, it downloads every store to that store's `mount_path` (`mountPath` in Java and PHP, `MountPath` in C# and Go). Cloud sessions use the same location under `/mnt/memory/`, so a store called "User Preferences" appears at `/mnt/memory/user-preferences/`. The session's system prompt tells the agent about the directory, and the agent handles memories with the file tools it already uses in its working directory.

The `write` and `edit` tools touch only the disk copy. The store learns of the change at the worker's next sync, or when the session goes idle if the worker is an SDK `EnvironmentWorker`. Until then the change is vulnerable. It disappears if the worker is killed instead of stopped, or if the final sync, which can take up to 60 seconds, doesn't upload it in that time.

Only store directories have a lasting copy behind them. The rest of `/mnt/memory/` isn't scratch space: the worker's file tools refuse to write there, and a file that a shell command places there never syncs to any store.

Observing memory needs nothing new. Reads and writes show up in the session's event stream as ordinary tool events. Memory versions, redaction, and viewing or editing memories in the Claude Console behave as they do for cloud sessions.